**`Method not found` (`-32601`) in SEP-2575**

`Method not found`, JSON-RPC error code `-32601`, is the response that the Model Context Protocol (MCP) proposal SEP-2575 (created 2025-06-18) requires when a client calls an RPC the server does not support. Returning it is a MUST for the server. On the HTTP transport, the status code of that response MUST be `404 Not Found`. The rule matters because SEP-2575 lets clients skip the `server/discover` RPC and call methods directly. The proposal is a Final historical record; the current MCP specification holds the authoritative requirements.